Marisol manages operations at a small wealth management firm. All of the firm's client records sit in one system, and she wants to look things up and fix entries while she is already working in Claude, without switching windows.

Her firm's system is Wealthbox, a CRM (customer relationship management software) built for financial advisors and wealth management firms. The Claude marketplace lists a Wealthbox connector for this purpose. Its one-line summary reads: "Search, update, and manage Wealthbox data from inside Claude." The connector brings a firm's Wealthbox data directly into Claude, so the searching, updating and managing happen there.

To get it, Marisol opens the listing at https://claude.com/marketplace/plugins/wealthbox-connector and selects Add to Claude, which opens in a new tab.